**Talking Points for Vendor Staff Who Send Application Links**

Software vendors whose products run on Claude, such as coding assistants or customer support tools, may ask a customer to apply to Anthropic for zero data retention or Enterprise Frontier Safeguards (EFS, in beta). These points help explain the process to that customer.

1. "The link opens the Verification Portal, which is Anthropic's site for applying to programs. Where it says platform or partner, it means us."

2. "This route is for you because we asked you to apply. A company with no vendor request uses the standard 'Apply for Enterprise Frontier Safeguards' process instead."

3. "If Anthropic has approved your company before, skip the application. Link your organization, then finish setup."

4. "Some models require data retention; Anthropic calls them Covered Models. With the data retention exemption, your requests to those models run under our Legacy zero data retention (Legacy ZDR). That depends on us: we must have Legacy ZDR and must have completed our own steps with Anthropic."

5. "The exemption covers your internal use only, and Cyber Verification Program requests are outside it."

6. "If we support EFS and you use it through us, the bucket and the key are yours. We help you set them up. Your team reviews each Safety Case."

7. "Enterprise Data Controls does not cover the requests you send through our product."

A vendor that lacks Legacy ZDR, or has not finished its steps with Anthropic, should say so plainly, since the customer's approval will not bring the exemption in that case.